**Which genome name goes with which organism in nf-core runs**

Human data pairs with GRCh38, mouse data with GRCm39, yeast data with R64-1-1 and fly data with BDGP6. A fifth genome, GRCh37, carries the label "legacy". These pairings are the common reference genomes given in the nextflow-development skill, a skill for running the nf-core rnaseq, sarek and atacseq pipelines that ships in the bio-research plugin of Anthropic's knowledge-work-plugins repository.